**Dismissed the wrong session. How do I restore the flag?**

*Clicked "Dismiss session" by accident in risk detection (self-hosted Claude Managed Agents). I figured it only hid the row for me.*

A dismissal can't be undone, and it isn't personal: the flag is removed for everyone in the workspace. The session becomes flagged again only if a later review flags it.

Two side effects come with it. A dismissed session isn't included in risk detection emails, and it doesn't count toward automatic pause. If this was a recent high-risk session, it no longer contributes to pausing that agent. Tell your teammates which session it was, since they've lost the flag too, and deal with the underlying problem directly.